A firmware engineer wants a hands-off setup line and asks whether software alone can put a Cardputer into the state where it accepts new firmware. According to the m5-onboard skill in Anthropic's cwc-makers plugin, it cannot. Native-USB ESP32-S3 boards (Cardputer, Cardputer-Adv, CoreS3) enter download mode, meaning the ROM bootloader, only through a physical sequence on the BtnG0 and BtnRST buttons that holds GPIO0 low across a reset pulse. The chip has no DTR/RTS bridge, so neither esptool nor pyserial can trigger it. The skill tells Claude not to automate the step with `esptool --before default_reset` or by toggling DTR/RTS in pyserial. Both are no-ops on native USB because those pins are not wired to EN, and adding them only hides the real prompt asking a person to press the buttons.